Partway through a temporary conversation with Claude, a user might decide the discussion is worth keeping in chat history. If the conversation was started in incognito mode, that isn't possible: there is no way to turn it into a regular chat or add it to history. Important information has to be saved before ending the session, because an incognito chat also can't be reopened after closing.